**What's the PROTAC story that Anthropic's Bio-Research plugin uses when it talks about project crises?**

PROTAC discovery is one of the historical examples in the plugin's Adversity Response Planning skill. As the skill tells it, the original plan was to create molecules that degrade one specific kinase. The crisis came when they didn't work for the intended target. The upgrade was to test systematically across the kinome, which mapped the degradable kinome and revealed that target engagement does not equal degradation. The skill judges this outcome more influential than if the original plan had succeeded.